Enterprise Frontier Safeguards (EFS), Anthropic's beta Zero Data Retention (ZDR) offering, calls for a new workspace when an organization has Legacy ZDR on either of two platforms: Claude Models on Google Cloud (Anthropic managed) and Claude Platform on AWS. On these platforms, create the new workspace and select **Enterprise Frontier Safeguards** during its creation.